The badge for Kenji's language-tutoring server looks sharp in a compact list but blurry when a client shows it on a large detail screen. He keeps swapping the single image for a bigger or smaller one, and one of the views always suffers.

He does not need to choose one. In the Model Context Protocol (MCP) specification, version 2026-07-28, `icons` is an array, and multiple icons can be provided to support different display contexts and resolutions. Each `Icon` needs a `src` URI and can carry optional `sizes` and `theme` fields that describe it.

```json
"icons": [
  { "src": "https://example.com/tutor-small.png", "sizes": ["48x48"] },
  { "src": "https://example.com/tutor-large.png", "sizes": ["96x96"] }
]
```

The selection is the client's job: clients should pick the most appropriate icon based on their UI requirements. Kenji supplies the options and labels them accurately.